**Q: My Claude Managed Agents webhook fired `session.status_idled`, but there's no reply text in the body. Did I misconfigure something?**

A: No, the payload is thin by design. Anthropic's `session.status_idled` event gives you `{type, id}` and nothing more. Your handler takes the ID and makes two follow-up calls: `sessions.retrieve(id)` returns the session's metadata, and `sessions.events.list(id)` returns the output. The `skill.md` file of the Slack bridge in Anthropic's claude-quickstarts repository (`managed-agents/slack`) describes the webhook as "a doorbell, not a delivery" and gives the rule "Push the signal, pull the data." The event tells you that a session has gone idle, and collecting what the agent produced is up to you.